The Messages API turns thinking on by default, which lets Claude reason before it answers without any extra field in the request. Some models have it off by default, and for those the developer sets the `thinking` field to turn it on. Accepted values differ by model. This Python request shows where the field goes, with adaptive thinking on Claude Opus 5.6:

```python
import anthropic

client = anthropic.Anthropic()

response = client.messages.create(
    model="claude-opus-5-6",
    max_tokens=16000,
    thinking={"type": "adaptive"},
    messages=[{"role": "user", "content": "Which is larger, 7/12 or 5/9?"}],
)
```